**Per-user override**

A per-user override is a spend limit written for one member through `POST /v1/organizations/spend_limits` in the Claude Enterprise Admin API. It pins that member to a specific cap on usage credit spending, whatever they would otherwise inherit from a seat tier, a group or the organization-wide default. Deleting the override with `DELETE /v1/organizations/spend_limits/{spend_limit_id}` returns the member to the inherited limit. The API is in public beta and available on Enterprise plans with usage credits enabled.